A long chat thread at an event-ticketing company argues over whether the scorer for its Claude API refund-policy bot is too lenient. Forty messages in, someone asks when the tests last produced output. No one knows.

That question should have come first. Before auditing an eval in depth, Claude Platform's eval guidance says to do one of two things: run the eval once end-to-end on a handful of cases, or find a recent results file. End-to-end means the whole path, from loading a case through the harness to a score from the grader. The reason is practical: a surprising number of eval-quality discussions turn out to be about code that does not currently run.

One engineer picks five cases and launches the runner. If scores come out, the leniency debate has real output to examine. If the runner crashes, the team repairs it before discussing the grader any further.